A billing analyst at a medical group works through spreadsheets with Claude on her own computer. One morning she finds that every new task she starts runs in the cloud, and the option to start one locally is gone.

Her Claude Enterprise organization has the unified HIPAA configuration, and an Owner turned on unified Claude, the experience that combines chat and Cowork (the setting is called **Chat and Cowork unified**). Once unified Claude is on for a member, that member's new tasks run in the cloud, and they can't start a new Cowork (local mode) task, meaning Cowork in Claude Desktop on their computer.

The fix is a custom role. Members who should stay on Cowork (local mode) get a custom role that doesn't include unified Claude. Owners can plan these roles before turning unified Claude on.